**Making one behavior apply to `create`, `stream` and `toolRunner`**

So that `create`, `stream` and `toolRunner` in the Anthropic TypeScript SDK all get a cross-cutting behavior, the repository's CLAUDE.md rules out method variants named in the `xWithY` pattern and directs the behavior to request options or middleware. A helper in anthropics/anthropic-sdk-typescript that sends requests takes `requestOptions` and also tags those requests. The tagging function is defined in `src/internal/stainless-helper-header.ts` and is called as:

```ts
helperHeader(...)
```